The Claude Tag API (beta, Claude Enterprise organizations only) adjusts the settings that govern Claude in Slack. It suits these needs:

- Claude has to be on or off in a single channel.
- A workspace's channels should all get the same behavior.
- Each channel must be approved before Claude answers in it.
- The Slack configuration lives in a repository.

One group should pick another tool: a team already working with Terraform manages Claude Tag through Terraform instead.